MongoDB, in the MongoDB Atlas cookbook for Claude Managed Agents, is the operational data store, the retrieval engine and the system of record, and the developer's application controls it. It is a different thing from the memory features that Claude Managed Agents manages natively on the platform. Connecting Atlas does not duplicate or replace that platform memory, because the two are complementary: one is under the application's control, and the other is handled by Managed Agents.